**Q: I heard `code_execution_20260521` is what brought in the 90-second timeout. Can I stay on `code_execution_20260120` to dodge it?**

Staying put won't change the runtime, because these two versions of the Claude API's code execution tool share the same one. What `code_execution_20260521` changes is the tool description that Claude reads. It tells Claude about the 90-second wall-clock limit on each Python cell in programmatic tool calling (sandboxed code calling your other tools), so Claude can budget long-running cells.

A cell that exceeds the limit returns a normal result with a non-zero `return_code` and a `detection_timeout` status message in its output. On Claude Haiku 4.5, programmatic tool calling isn't available, and both versions act like `code_execution_20250825`.